A backend engineer, Ravi, has two jobs this month: screen new seller listings as they arrive, and go back over a large archive that was never checked. His script loops through the archive one request at a time, sending the same long field definitions on every call.

His pipeline follows the Claude Cookbook guide "Content policy enforcement with Claude", where extraction (Claude filling typed fields from content according to a schema) is the one model call per item. The guide gives two measures for running that step at volume. First, put the extraction schema in a cached prefix of the prompt, since it repeats across calls. Second, run backfills such as the archive through the Batch API. Policy compilation needs neither measure at this scale, because it runs only once per policy change.